Two teammates follow the same onboarding note and type `/web-setup` in Claude Code. Jonas sees `Unknown command`. Mei sees `Cloud sessions are disabled by your organization's policy. Contact your organization admin to enable them.` They assume they have two separate problems.

One cause can explain both. When an organization's `allow_remote_sessions` policy is off, Claude Code shows the policy message when you create a cloud session from the terminal and when you submit a command that needs cloud sessions, such as `/teleport`, `/remote-env` or `/web-setup`. Before v2.1.268, submitting one of those commands returned `Unknown command` instead. If Jonas runs a version older than v2.1.268, his message is the earlier wording of the same denial. Both can keep working in a local session.